**How long did each tool call take, and what did it return?**

*Trying to work out which step of my Claude Managed Agents session is slow. Does the `ant` CLI expose that?*

Durations are in the standard terminal view of `ant beta:sessions connect` (version 1.32.0 or later). It lists messages and tool calls live, each call with its duration and outcome, and a status bar tells you whether the session is running, idle, or waiting for your approval.

What a tool received and returned counts as detail, along with token usage and status events. Ctrl+O shows or hides that detail. To have it on screen from the moment you attach, add `--verbose` or its short form `-v`:

```bash
ant beta:sessions connect sesn_011CZkZAtmR3yMPDzynEDxu7 --verbose
```